# Recipe: a Python preflight check for advisor pairs

A service that lets operators configure both models of the Claude API advisor tool (beta) can catch bad combinations at startup. The executor is the request's top-level `model`; the advisor is the `model` inside the `advisor_20260301` tool definition. The API answers an invalid combination with `400 invalid_request_error`, because the advisor has to be at least as capable as the executor.

The valid sets for the executors below nest, so each one can be built from a smaller one:

```python
TOP = {"claude-mythos-5-2", "claude-fable-5-2", "claude-mythos-5-1",
       "claude-fable-5-1", "claude-mythos-5", "claude-fable-5",
       "claude-opus-5-6", "claude-opus-5-5", "claude-opus-5"}
OPUS_47 = TOP | {"claude-sonnet-5-6", "claude-opus-4-8",
                 "claude-opus-4-7", "claude-sonnet-5-5"}
SONNET_5 = OPUS_47 | {"claude-sonnet-5", "claude-haiku-5-5"}
OPUS_46 = SONNET_5 | {"claude-opus-4-6"}
WIDEST = OPUS_46 | {"claude-sonnet-4-6"}

VALID = {
    "claude-haiku-4-5": WIDEST, "claude-sonnet-4-6": WIDEST,
    "claude-opus-4-6": OPUS_46,
    "claude-sonnet-5": SONNET_5, "claude-haiku-5-5": SONNET_5,
    "claude-opus-4-7": OPUS_47, "claude-opus-4-8": OPUS_47,
    "claude-opus-5-6": TOP, "claude-opus-5-5": TOP, "claude-opus-5": TOP,
    "claude-fable-5": TOP, "claude-mythos-5": TOP,
    "claude-sonnet-5-6": TOP | {"claude-sonnet-5-6"},
}

def check(executor, advisor):
    if advisor not in VALID[executor]:
        raise ValueError(f"{advisor} cannot advise {executor}")
```

Haiku 4.5 and Sonnet 4.6 executors take all seventeen advisors. Opus 4.6 loses only `claude-sonnet-4-6`. Sonnet 5 and Haiku 5.5 also lose `claude-opus-4-6`. Opus 4.7 and Opus 4.8 drop `claude-sonnet-5` and `claude-haiku-5-5` as well. The nine models in `TOP` are the full list for Opus 5.6, Opus 5.5, Opus 5, Fable 5 and Mythos 5 executors, while Sonnet 5.6 gets those nine plus itself.

The table omits Sonnet 5.5 and the Fable and Mythos 5.1 and 5.2 executors, which have their own lists. It also can't see organization settings: an advisor that requires data retention, such as Claude Opus 5.6, returns the same 400 when the organization doesn't meet that requirement, and `claude-opus-5-5` is the substitute.